Scripting the Claude connection for a car-dealership lead responder on Lambda, a developer stalls on one question: how will Anthropic find the public keys that verify tokens signed by AWS?

In Workload Identity Federation, the federation issuer carries that setting in its `jwks` field. JWKS stands for JSON Web Key Set. An AWS account's STS issuer URL exposes a public JWKS endpoint, so the issuer uses discovery mode:

```json
{
  "name": "aws-sts",
  "issuer_url": "https://<uuid>.tokens.sts.global.api.aws",
  "jwks": { "type": "discovery" }
}
```

The `issuer_url` must be the dealership's own, since the URL is unique to each AWS account. It is shown under **IAM > Account settings** after outbound web identity federation is enabled. These values apply equally in the Claude Console's **Connect workload** wizard and in the Admin API.